Workday Developer Agent is Workday's purpose-built agent for developing Workday Extend apps. It is distinct from Claude Code: a plugin called Workday Developer Agent for Claude lets Claude Code pass Extend tasks to it, and the agent carries out the file work. In VS Code or Cursor, it runs in the Developer Agent panel after its extension has been installed and signed in.